# Three exits from a streaming tool-runner turn: break, throw, re-issue

An application that streams with the Claude API's TypeScript tool runner (`client.beta.messages.toolRunner`, a beta helper, with `stream: true`) regains control after each turn and before that turn's tools execute. The normal path is to continue. For a turn carrying a `tool_use` block, continuing is right only when `stop_reason` is `tool_use` or `pause_turn`. The Zod schema on a `betaZodTool` cannot stand in for this test, since input that was cut short may validate anyway. Other outcomes take one of three exits.

**Break quietly.** A `refusal` stop can interrupt a `tool_use` mid-input, so the loop ends and no tool runs. An `end_turn` stop on a message that has a `tool_use` block gets the same treatment, because after a fallback the block can belong to the model that refused.

**Throw and stay down.** Any remaining stop reason on a tool-calling turn means the input was cut off. `schema_enforcement_failed` says the output never matched the schema and is fatal on any turn, with or without a tool call; the comparison is spelled `(message.stop_reason as string) === "schema_enforcement_failed"`. Both raise an error class that the application defines so the handler can recognize it.

**Re-issue.** Two failures are worth another try: tool-input JSON that cannot be parsed, and a connection lost mid-stream. Neither is an `Anthropic.APIError`, so the handler reaches them by elimination.

```typescript
class TruncatedToolInput extends Error {}

// in the catch block around the for await loops
if (err instanceof Anthropic.APIError || err instanceof TruncatedToolInput || attempt >= 2) throw err;
runner = client.beta.messages.toolRunner({ ...runner.params });
```

Here `attempt` counts consecutive failed turns, and the final line builds a fresh runner from the conversation so far.